**Closing steps of a full Claude Tag audit**

A full Claude Tag audit goes beyond the lists returned by the Claude Tag API (beta, Claude Enterprise only). After gathering Slack workspaces, channels and Bundle attachments, check claude.ai for access and channels that those lists leave out. Then flag any settings and access that your policy forbids. Two examples are an unapproved channel where Claude is on and a guest policy of `allow`.